**How Claude Tag memory accumulates**

Claude Tag memory, the notes Claude keeps for a Slack channel, builds up in three ways. First, a user can tell Claude what to keep, for example by saying "remember for this channel: reports go out as tables", and Claude saves that instruction. Second, Claude saves facts on its own as it works, such as decisions the channel made. Third, Claude can read past sessions in the channel when asked to look back at them.